**`page.data`, `memory.path` and `memory.content`**

`page.data` holds the entries returned when you list a Claude Managed Agents memory store (a public beta container for an agent's text files) with the Anthropic Python SDK. Entries whose `type` is `"memory"` expose `path`, the file's location in the store, and `content`, its text. The listing uses `view="full"` so that content is included.

```python
page = client.beta.memory_stores.memories.list(
    store.id,
    view="full",
)
for memory in page.data:
    if memory.type == "memory":
        print(f"=== {memory.path} ===")
        print(memory.content)
        print()
```